**Q: Is there any prompt-level trick for making a Claude agent wrap up its work sooner, without switching models?**

Yes, and it has two parts that go together. First, tell the agent that time matters. Second, show it the elapsed time on every request, not just once at the start. The pair can make an agent finish sooner and cost less.

The catch is quality. In Anthropic's test of a single Claude Opus 5.5 agent at `medium` effort, the median DRACO research task became faster and cheaper, but the average score dropped 4.1 points. On an internal physics set, the score dropped 3.0 points. Run your own tasks with and without the two changes, and compare the scores before you adopt them.